Every new AI conversation starts the same way for Kenji, a solo mobile developer: he retypes what his app is for, what he cares about and which limits he works under. When he skips that step, the answers miss the point. He is also unsure where better AI habits would help him most.

The first module of the Claude Academy course AI Fluency for Builders, called Introduction and AI Fluency framework, addresses both problems in 2 lessons. Kenji would build a reusable brief that hands AI his values, constraints and context. He would learn to tell the inner loop from the outer loop. He would also map his current work to the 4Ds (Delegation, Description, Discernment and Diligence, the four competencies of the 4D Framework) to find his biggest opportunity. Examples use Claude.ai, and any AI assistant works for practice.